A lending platform's agreements overflow Claude's context window, so its developer needs meta-summarization: summarize pieces, then merge. Anthropic's Python example for the Claude API uses 20,000-character chunks. It is shown here with the final prompt abridged:

```python
client = anthropic.Anthropic()

def chunk_text(text, chunk_size=20000):
    return [text[i : i + chunk_size] for i in range(0, len(text), chunk_size)]

def summarize_long_document(
    text, details_to_extract, model="claude-opus-5-6", max_tokens=16000
):
    chunk_summaries = [
        summarize_document(
            chunk, details_to_extract, model=model, max_tokens=max_tokens
        )
        for chunk in chunk_text(text)
    ]
    final_summary_prompt = f"""Combine the following summaries of the document from different truthful sources into a coherent overall summary:

    <chunked_summaries>
    {"".join(chunk_summaries)}
    </chunked_summaries>
    """
    response = client.messages.create(
        model=model,
        max_tokens=max_tokens,
        system="You are a legal expert that summarizes notes on one document.",
        messages=[{"role": "user", "content": final_summary_prompt}],
    )
    return next(block.text for block in response.content if block.type == "text")
```

Here `summarize_document()` is the developer's own single-pass function, which takes text and a list of details to extract and returns a summary. It runs once per chunk, and one final `client.messages.create` call merges the results. The defaults are `claude-opus-5-6` and `max_tokens=16000`.